**How to build a skill chain with the Zoom plugin's Query Routing Playbook**

The Query Routing Playbook belongs to the `zoom-general` skill of the partner-built Zoom plugin for Claude, in Anthropic's knowledge-work-plugins repository. It lays out an order for assembling the skills that answer a developer query.

1. Open with `zoom-general`, which handles triage and architecture.
2. If any protected resource access is required, add `zoom-oauth`. This is the skill for authentication and authorization design, and it receives queries on OAuth, scopes, S2S and token strategy.
3. Choose one primary runtime/API skill: `zoom-meeting-sdk`, `zoom-video-sdk` or `zoom-rest-api`.
4. Bring in event/media skills (`zoom-webhooks`, `zoom-websockets`, `zoom-rtms`) according to the requirements.
5. Leave the chain minimal. A skill with no explicit need behind it stays out.

The result is expressed in a JSON handoff contract with four fields, `selected_skills`, `execution_order`, `assumptions` and `next_actions`. Producing those four from a complex query is the playbook's stated goal. Its sample contract looks like this:

```json
{
  "selected_skills": [
    "zoom-general",
    "zoom-oauth",
    "zoom-meeting-sdk",
    "zoom-webhooks"
  ],
  "execution_order": [
    "zoom-general",
    "zoom-oauth",
    "zoom-meeting-sdk",
    "zoom-webhooks"
  ],
  "assumptions": [
    "embedded meeting experience required",
    "server-side event endpoint available"
  ],
  "next_actions": [
    "confirm OAuth scopes",
    "implement auth/token flow",
    "implement runtime integration",
    "implement event consumer and verification"
  ]
}
```

This sample follows the steps in order: triage, authentication, one primary runtime skill and one event skill. The two assumptions record that an embedded meeting experience is required and that a server-side event endpoint is available.